Too many calls to Claude Managed Agents (beta) get the client two pieces of information back: what went wrong and how long to pause. The pause arrives as a count of seconds in the `retry-after` response header. The cause is in the JSON body, which has the same shape as any other Anthropic API error (`type`, `error` and `request_id` at the top level). For an exceeded rate limit, the inner error type reads `rate_limit_error` and the HTTP status code is `429`.